After a pricing rollout, a DevOps engineer at a media company sees the contracted rates in Claude Code for every model except one. He wonders whether the whole table is broken and considers redeploying it from scratch.

The table is the `modelPricing` key, a managed-only setting in Claude Code v2.1.242 or later that holds per-model rate rows under `overrides` and an optional overall `multiplier`. Claude Code handles bad values piece by piece. When a row has a rate it can't parse, it drops that row and keeps the rest of the setting. When the `multiplier` can't be parsed, it drops the `multiplier` and keeps the rows.

So the engineer starts with the odd model's row and checks that each rate is a value from 0 to 10000. Had the overall discount gone missing, he would check that `multiplier` is a number greater than 0 and at most 10.